**Two starting points for a trade study report: a hand-filled matrix or a variant manifest**

The trade-study-report skill in Claude for Manufacturing ranks design options from scores that already exist, and it performs no engineering analysis of its own. The scores reach it in one of two ways.

**A matrix filled in by hand.** This path needs no connector and no CAD backend, since a filled-in matrix and pasted figures are enough. The matrix and analysis results can also be read from Microsoft 365 documents, and cost can come from the ERP (Oracle NetSuite or Infor M3) when one is connected. Scores may be drawn from a simulation report or from engineering judgment that is plainly labeled as judgment.

**A variant manifest.** When the plugin's `design-space-explore` skill has output a manifest of design variants, trade-study-report consumes it. Scores are taken from the `properties` and `analysis_results` of each variant, without re-deriving any number the manifest has computed and without re-running analyses.

| | Hand-filled matrix | Variant manifest |
|---|---|---|
| Every score cited to its source document | Yes | Yes |
| Manifest-level signals surfaced before scoring | Not applicable | Three |

The manifest path adds these three checks:

- A variant marked `status: regeneration_failed` or `status: skipped` is an unevaluated option. It stays on the list, is left out of the ranking, and the exclusion is stated. It is never scored and never silently dropped.
- If `requested_not_driving` is non-empty, part of the requested design space was never explored, and the skill says so.
- If the manifest shows `variant_count_confirmed: false`, nobody confirmed the variant set with the engineer before generation, and the report notes it.